# How to get a Claude Cowork task started and find its files

Cowork is the way of working with Claude in which you state an outcome and Claude takes the steps, such as reading files and creating documents. These instructions start from the legacy layout, where **Chat** and **Cowork** are separate options in the message box.

1. **Open a new conversation** at claude.ai/new or in Claude Desktop, and look for **Cowork** in the message box.
2. **Leave incognito.** Cowork is unavailable in incognito chats, which hide both options. They reappear once incognito is off.
3. **Check for an organization block.** In Claude Desktop, go to **Settings > Cowork**. The text "Cowork isn't enabled for your organization" means that the feature is switched off, and you need to ask an admin to enable it.
4. **Consider whether there is anything to select.** Some accounts have Chat and Cowork combined, and they show neither option. On such an account, skip the selection and write your task in any new conversation.
5. **Describe the outcome and send the message.** Select **Cowork** first if the option is shown.

When the task is finished, the files may not be where you assumed. Two checks cover this:

- Confirm that you granted Claude the appropriate file access permissions.
- Reread what Claude reported on completing the task. It specifies the output location, which is the place to look for the files.